**Budget errors and the scripts that follow them**

A budget error is the first warning a script gets in a Claude Managed Agents session with async tools: the server ends a script that makes another call after its first one. It also ends scripts it had paused because the agent has a lot of unread output. Both kinds can be kept by raising or removing the budget before any open call on their thread gets a result. For a call waiting on you, do that before answering. When only MCP Tasks run on a thread, the server cancels them and ends their scripts.